Which law governs a trade secret question depends on the level and the state. Federally, Claude is told to use 18 U.S.C. § 1836 et seq., the Defend Trade Secrets Act. For state law, it uses the applicable version of the Uniform Trade Secrets Act (UTSA), or the common-law test in non-UTSA jurisdictions. New York and Massachusetts are listed as such jurisdictions by the infringement-triage skill, which sets out this framework in Anthropic's ip-legal plugin within claude-for-legal.